Before announcing anything to the teachers, a school's technology coordinator wants proof that Claude can now get at the curriculum pages in Notion. He considered asking a few lesson-plan questions and guessing from the answers, but a direct check exists.

Claude Tag's Notion connection is verified by asking Claude what it has access to. He picks a channel where the Notion connector is on, starts a new thread and sends:

```text
@Claude what can you access from this channel?
```

Notion appears in the list once the connector is live. The new thread matters, because new threads pick up the connector on their own, while in an existing thread Claude has to be asked to use the service by name. The curriculum pages must also be shared with the Notion integration, since nothing is reachable until shared.